# Reading a 403 behind the self-hosted Agent Proxy

Many different refusals share status 403 when Claude Code sessions run behind the self-hosted Agent Proxy, so the text of the response is what points to the fix. A bundle, mentioned below, is a set of allowed domains and credentials that applies to sessions.

| Text of the 403 | Meaning | Action |
| :- | :- | :- |
| Starts with `request blocked: no rule allows host` | One cause is that no bundle applying to this session allows the host. | If sessions should reach the host, allow it in a bundle and check where the bundle applies. |
| Includes `a call that its operator blocks` or `operator blocks S3 and Cloud Storage copies` | Your `SELF_HOSTED_AGENT_PROXY_BLOCK_DANGEROUS_CLOUD_CALLS` setting blocks the call. | Use any alternative the body names, or review the types you block. |
| Starts with `request refused by the agent proxy, not by Google:` | One cause is a Google Cloud service account key, whose access token the proxy sends only on some Cloud Storage JSON API and BigQuery calls. | Read the rest of the body. Set clients to upload in one request, since resumable uploads are refused. |
| `Access restricted by network policy. Contact IT Administrator.` | One cause is a program calling the Claude API with another organization's key. | Allow API keys from that organization through the proxy. |
| Says something is "not enabled for this organization" | The error arises during setup. | Contact your Anthropic account team about the organization of the key. |
| `Proxy refused to open a tunnel: 403` | One cause is that Anthropic refuses the proxy for your organization. | Run `claude self-hosted-agent-proxy doctor` and read the `API:` line. |